Amara is sketching a command-line assistant for a public library's reference desk. She has Claude on one side and a server full of catalog tools on the other, and she wants to know where in her code the two actually meet before she starts typing.

The connecting piece is a Model Context Protocol (MCP) client, the code that communicates with an MCP server. An application that links Claude to an MCP server uses its client at two points. The first comes before the request to Claude: the application gets the list of available tools so it can send them along. The second comes when Claude requests a tool: the application uses the client to execute it. In the Python project from the Claude Academy course "Introduction to Model Context Protocol", those two points correspond to the custom client's `list_tools()` and `call_tool()` methods.